Finding an application's bottlenecks and then implementing optimizations is work that Anthropic proposes giving to a specialized agent. Watching how database queries perform, proposing indexing strategies, or improving algorithm implementations on the basis of production metrics are among the things Anthropic says it can do. The guide "Scaling agentic coding across your organization" (insights as of August 2025) lists agents of this type under the name performance optimization agents.